**When runner kernel settings must be in place**

Writing the kernel config files on a live VM isn't the last step for a Claude Code self-hosted runner behind the self-hosted Agent Proxy, which is in public beta. Keeping `smc` and `rxrpc` from loading, disabling Multipath TCP, and stopping kernel DNS lookups all need to ship inside the VM image, or else the Linux VM needs a reboot ahead of the runner's start. To confirm that the three settings are there, run the egress check script, which tests for them.